`STOREFRONT_FENCE` and `MERCHANT_FENCE` are the per-role constants that hold the fence label and notice in the anthropics/commerce-agents reference agents. A fence is the labeled wrapper placed around third-party content such as tool results. `STOREFRONT_FENCE` is defined in `shopping_agent/fencing.py` and `MERCHANT_FENCE` in `merchant_agent/fencing.py`. The notice appears a single time, in the static prompt, and nothing untrusted is in it.